**`az role assignment create` for Anthropic's CMEK service principal**

In the Azure CLI, `az role assignment create` is the command that gives Anthropic access to a customer-managed encryption key (CMEK) for Claude. It assigns Key Vault Crypto Service Encryption User to Anthropic's service principal, with the scope set to one key instead of the vault.

```bash
VAULT_ID=$(az keyvault show --name <your-vault-name> --query id -o tsv)

az role assignment create \
  --role "Key Vault Crypto Service Encryption User" \
  --assignee-object-id <sp-object-id> \
  --assignee-principal-type ServicePrincipal \
  --scope "${VAULT_ID}/keys/<your-key-name>"
```

For `<sp-object-id>`, use the `id` returned when you created the service principal with `az ad sp create --id 8635ae1a-3e5d-44e8-a4ed-e0f614466f87`.